A product lead comparing AI assistants for her team wants to know what made one stand out for a company that had already tried it at scale. Anthropic's case study on Zapier and Claude Enterprise names three things that set Claude apart for Zapier: its artifacts, its features, and its sophisticated reasoning capabilities. Artifacts drew the most specific praise. Reid Robinson, Lead Product Manager of AI at Zapier, said, "Artifacts were one of the first things I'd seen that could bring ideas to life so quickly and simply." Zapier's Design teams later used artifacts to prototype design concepts in real time during customer interviews, one concrete place where that speed showed up.